**Why agentic systems need new security thinking**

Traditional software executes predefined logic. Agentic AI systems work differently, carrying out multi-step operations with varying degrees of autonomy. Anthropic's guide "Zero Trust for AI Agents" starts from this contrast and argues that agentic AI brings capabilities that existing security models were not designed to address.

The guide names five traits of agentic systems that raise security considerations. Agents execute operations without human approval at each step, they have tool access, they make decisions, they keep context across sessions, and they coordinate with other agents. Three of these are examined here.

*Acting without step-by-step approval.* An agent does not need a person to initiate or approve each operation. One that is researching a topic might search the web, synthesize what it finds and produce a report with no human review. The guide points out that the same efficiency lets a manipulated agent cause harm at machine speed.

*Making decisions.* An agent has to interpret its instructions and choose how to reach a goal, and that introduces ambiguity which attackers can exploit. In the guide's words, "An instruction that seems benign to humans might be interpreted by an agent in ways that enable very different outcomes."

*Remembering.* Context persistence is an agent's ability to maintain memory across sessions. An AI assistant that recalls previous interactions, learned preferences and knowledge is more capable, and the guide notes that this memory also creates new data protection needs.